**Q: Worktrees, subagents, cross-session messaging. Are these competing ways to run Claude Code in parallel? Do I have to pick one?**

They solve different problems, so the choice depends on what you need. A git worktree is a separate working directory with its own branch, and its job in Claude Code is to isolate file edits. Subagents divide up the work within a single session. Cross-session messaging lets Claude pass findings between the sessions running in your worktrees.

You also aren't limited to one approach: worktrees and subagents can be used together. If your worry is two sessions changing the same files, worktrees are the feature that addresses it.